Claude Platform on AWS mirrors the Claude API's keep-tail compaction list in four model families. For Fable that means Claude Fable 5.2, 5.1 and 5; for Opus, Claude Opus 5.6, 5.5, 5, 4.8, 4.7 and 4.6; for Sonnet, Claude Sonnet 5.6, 5.5, 5 and 4.6; and for Haiku, Claude Haiku 5.5. Keep-tail compaction is a Messages API beta there, summarizing a conversation's older turns and sending the recent turns verbatim after the summary block. Mythos models, which the Claude API lists, are not included.